A florist's customer in Sydney asks the shop's assistant about delivery "tomorrow morning," while the server it runs on sits many hours behind. The developer, Ines, needs the agent to reason from the customer's clock rather than the machine's.

The example host in `anthropics/commerce-agents` calls `datetime.now()`, and that value is the server's clock. The `/scaffold-commerce-agent` command of the commerce-builder Claude Code plugin says to pass the user's IANA `timezone` on the session context, or alternatively an aware `now`, a timestamp that carries its zone. An IANA time zone is a standard zone name such as Australia/Sydney.

The command's interview asks for the user's time zone when requests name times, and a skipped answer defaults to the server's clock. Since the florist's requests name times, Ines supplies `timezone` on each session's context.